# `constants.py` and `config.example.toml` in computer-use-best-practices

`constants.py` sits at the top level of the computer-use-best-practices project in anthropics/claude-quickstarts, a macOS reference implementation of computer use with Claude. It holds the `Config` dataclass, the `cfg` instance of that class, the prompts and derived sets. Next to it, `config.example.toml` serves as a template for `CU_CONFIG` overrides.

```
constants.py            Config dataclass + cfg instance, prompts, derived sets
config.example.toml     template for CU_CONFIG overrides
```